**My default `anthropic` provider block has only `organization_id`. Which credential does it run with, and can that change without me editing anything?**

It uses whatever the environment offers, for example a federation profile named in `ANTHROPIC_PROFILE` or the active `ant auth login` profile:

```hcl
provider "anthropic" {
  organization_id = var.organization_id
}
```

So yes, it can change. Every login makes its profile active. Run `ant auth login --profile research` and this block picks up the research profile as well, unless an environment variable comes earlier in the credential lookup order. If that profile belongs to a different organization, Anthropic's Terraform provider stops with an error before any plan or apply. Running `ant profile activate default` switches you back.